**Briefing: Claude Sonnet 4.5 is retired on the Claude API**

Anthropic's Claude changelog carries an entry dated Nov 30, 2026, titled "Claude Sonnet 4.5 is now retired." The entry is labeled Deprecated and is filed under the Engineering department for the API account type. Retirement here has a concrete meaning: requests to Claude Sonnet 4.5 on the Claude API now return an error.

**Which calls are affected.** A model ID is the string that a request uses to name the model it wants. Two IDs are covered by the retirement:

- `claude-sonnet-4-5-20250929`
- `claude-sonnet-4-5`

A call to either one returns an error, so the shorter ID is no way around the retirement of the longer one. Any app that still uses either ID stops working until someone changes it.

**Where the timing applies.** The retirement that the changelog announces is on the Claude API. Two other platforms, Amazon Bedrock and Claude Models on Google Cloud (Google managed), set their own schedules, and Anthropic notes that dates there can differ. A team that reaches Claude Sonnet 4.5 through one of those platforms therefore cannot read its own retirement date from the Nov 30, 2026 entry, while a team that calls the Claude API is already receiving errors from both IDs.